An integration that tags claude.ai projects through the Admin API depends on two things being in place first. The Claude Enterprise organization must have access to the project tags beta, and it must have a category to tag with, such as `team` or `cost_code`. That category is a tag key. An organization owner creates it in claude.ai by going to **Organization settings** and using the tags page (https://claude.ai/admin-settings/tags).